**Fix quietly, or tell someone first?**

Noticing that writes to the company's bucket are failing, an engineer on a code-review bot plans to repair it alone and assumes the pending data is parked somewhere safe until then. For Enterprise Frontier Safeguards (EFS, in beta), that assumption is wrong.

Sealed Safety Data (prompts, responses, and model reasoning, encrypted in Anthropic's format) has no backup destination. On Amazon S3 and Google Cloud Storage alike, Anthropic doesn't redirect it to Anthropic-managed storage. It retries failed writes for a limited time, then deletes whatever hasn't reached the bucket.

The engineer should tell the company's Anthropic account team as soon as the failure is noticed, and work on restoring the bucket. Requests keep working during a grace period of up to 24 hours, so a responsive bot doesn't mean the data is being stored; after that period, Anthropic might refuse requests.